Lena maintains a greenhouse dashboard whose assistant fetches readings through tools written by an outside supplier. After one supplier update, a field arrived under a different name and her charts went blank. She began writing hand-made checks for every tool.

The Model Context Protocol (MCP) has a standard mechanism for this. A tool may declare an `outputSchema`, a JSON Schema describing its structured result. That result arrives as `structuredContent`, and the MCP specification asks clients to validate it against the declared schema. Declaring a schema is optional, so some tools have none to check against.

Lena should read each tool's `outputSchema` when listing tools and test results against it. The Rust MCP client tutorial for the 2026-07-28 revision does so with the `jsonschema` crate, because the `rmcp` SDK does not perform this validation. The root of an `outputSchema` may be any JSON Schema, not just an object.